**Q: New to all this. What does the Model Context Protocol actually let an assistant like Claude do?**

The Model Context Protocol (MCP), Anthropic's open standard for linking AI applications with tools and data, gives AI assistants like Claude a standardized way to do four things:

- Connect to external tools and services
- Access data from various sources
- Perform actions on behalf of users
- Maintain security and user control

So MCP covers more than reading information. Through an MCP server, which appears in Claude as a connector, Claude can also act for the user, for example by creating or modifying something. The fourth item is part of the design too: users authenticate each connector individually and can disconnect at any time.